**Briefing for a new on-call engineer: the first checks for deploy incidents**

The deploy-rollout triage reference in Anthropic's On-Call Kit is example content that each team replaces with its own, but it shows how an ordered checklist works. There are five first checks. They run in sequence, and the responder stops once the timeline explains the symptom.

Check one builds the timeline of recent changes.

Check two asks whether the deploy pipeline is healthy. Its purpose is to separate "our change is bad" from "the deploy machinery is bad", so it examines the deploy system's own error rate and queue. The example metrics are `deploy.pipeline.state` and `deploy.queue.age`.

Check three turns to the receiver. Whenever one system has stopped talking to another by webhook, notification or callback, the receiving side's access log is read for the sender's calls before anyone theorizes about the sender. Finding no entries indicates a different incident from finding entries with errors. The reference names a 403 carrying an unexpected identity as the single most common result.

Check four applies when a human's hand-applied mitigation has disappeared. The responder looks at template apply events in the `deploys` feed around the time it vanished. Where deployment automation manages the config from a template, it has usually re-applied that template over the manual change. The durable fix therefore has to land in the template, and the manual path serves only to buy time until the next apply.

Check five is a full read of one representative failed deploy's log, taken from the log store. A summary line can mislead, since deploy "failures" are frequently quota errors or admission and policy rejections masquerading as code problems.